**The admin console form is filled in, but coding sessions don't show up**

Beatriz, the workspace administrator at an architecture firm, found an OpenTelemetry form under **Monitoring** in the admin console's Data and privacy settings and entered her collector there. Days later she still sees nothing from the two developers who use Claude Code.

That form belongs to Cowork and applies to Cowork sessions only. Neither the Claude Code terminal CLI nor the Code tab in the Claude Desktop app exports to a collector set there.

For the developers, Beatriz configures Claude Code's own OpenTelemetry variables, which administrators can set for all users in the `env` block of the managed settings file. These include `CLAUDE_CODE_ENABLE_TELEMETRY`, the exporter selectors such as `OTEL_METRICS_EXPORTER`, and `OTEL_EXPORTER_OTLP_ENDPOINT`. Code tab sessions read managed settings from the sources that reach each kind of Desktop session.